**Checking a Plugin's settings from the shell**

From a terminal, a Claude Enterprise administrator can see which members an organization-owned Plugin is for with a single GET request to `api.anthropic.com`. Two headers go with it: `anthropic-version: 2026-10-21` and an `Authorization: Bearer` header carrying an accepted key, for instance a `read:org_audit` Admin API key. This curl command calls the Claude API's List Plugin Installation Settings endpoint in the Plugins API:

```bash
curl https://api.anthropic.com/v1/organizations/plugins/$PLUGIN_ID/installation_settings \
    -H 'anthropic-version: 2026-10-21' \
    -H "Authorization: Bearer $ANTHROPIC_API_KEY"
```